A data analyst at a logistics company builds a daily report of agent sessions, and sessions created exactly at midnight keep showing up in two reports. The cause is a boundary counted twice. The beta List Sessions endpoint for Claude Managed Agents on Amazon Bedrock, `GET /anthropic/v1/sessions`, offers four date-time query parameters that control the edges precisely:

- `created_at[gt]`: created after the time, exclusive
- `created_at[gte]`: created at or after the time, inclusive
- `created_at[lt]`: created before the time, exclusive
- `created_at[lte]`: created at or before the time, inclusive

An inclusive start with an exclusive end puts a midnight session in one day only:

```
GET /anthropic/v1/sessions?created_at[gte]=2026-03-15T00:00:00Z&created_at[lt]=2026-03-16T00:00:00Z
```

All four parameters compare against the moment the session was created.